Adding text to Claude Code's spinner means changing an event on its way through, which is called rewriting the event. Rewriting is one of three responses open to a hook, the event handler inside a Claude Code mod (a plugin written in JavaScript or TypeScript). Taking note of an event without altering it is observing. Handling it outright so that the normal behavior never runs, such as refusing a command, is answering. The `ui.render` hook below rewrites by handing a modified event to `next`:

```javascript
let calls = 0

export function register(on) {
  on('ui.render', { component: 'Spinner' }, async ($, e, next) => {
    return next({ ...e, props: { ...e.props, suffix: ' · tool calls: ' + calls + '…' } })
  })
}
```